The smb-onboard skill in Anthropic's Small Business plugin treats website research as a shortcut when a site exists and never as a requirement. If the business has no website, or the owner skips the step, Claude is told to convey that nothing is lost and move straight to the interview. The skill's website-research reference offers this line:

```
No problem — I'll just ask a few questions instead.
```